In a travel-planning chatbot, one function asks the Claude API to summarize old turns, and a separate function sends ordinary chat turns. The developer attached the beta header only in the summarizing function, assuming that the feature was finished once the summary came back.

The feature is on-demand compaction, requested with `"compaction": {"type": "summarize"}`, and it returns a signed `compaction` block that stands in for the summarized messages. It is a beta, and its header, `compact-2026-09-04`, is required in two places: on the compaction request itself, and on every later request that carries the block.

Because the block stays first in the history on every request after the app adopts it, the ordinary chat function carries it on each turn from then on. That function therefore needs the `compact-2026-09-04` header as well, for the rest of the trip-planning conversation.